A systems administrator at a catering supplier has just received two long strings from the colleague who runs Salesforce, labeled "consumer key" and "consumer secret." Claude's form uses different labels, and he isn't sure which string belongs where.

He is configuring the Salesforce MCP connector for Salesforce in Claude, the plugin that brings Salesforce data into Claude, and he needs Primary Owner or Owner access to do it. In Claude, he goes to Organization settings > Connectors and selects "Salesforce (Beta)." The External Client App's consumer key goes in the OAuth client ID field, and its consumer secret goes in the OAuth client secret field. Then he saves. The Salesforce admin must already have turned on the Salesforce MCP server. The plugin is in beta on all paid plans for organizations Salesforce approves.